Your input can sit unread while the scripts remain open in a Claude Managed Agents (beta) session with async tools. It happens when the thread was idle at `requires_action`, you sent an answer or a message, one call still waits on you, and the restart meets an `exhausted` error from outside a model request. Such an error is a `session.error` event with `retry_status` of type `exhausted`. Nothing reads what you sent before the thread's next input, and the idle event shows `requires_action` again.